**`Plugin name "<name>" is reserved: it passes as one of Anthropic's own`**

This message is printed by `claude plugin validate`, the Claude Code command that checks plugin and marketplace manifests. It means the plugin's `name` is one of the reserved names. To resolve it, rename the plugin after what it does, then run the validator again to confirm that the message is gone.